**Q: I reran the command after a `sidecar_fetch_` verification error in Claude Code. How can I tell from the output whether it actually went through this time?**

Look for the success line that belongs to the command you ran. With `claude update`, the update worked if the output includes a line ending in `to version <new version>`, where the placeholder is the version you moved to. With `claude install`, success is the line `Claude Code successfully installed!`. If you instead see `Release verification failed for Claude Code` once more, Claude Code still couldn't confirm the release is genuine and installed nothing. In that case, report the problem and include the full text of the message.